**Keeping planning prose out of a benchmark grader**

An agentic search response from the Messages API mixes its conclusion with planning notes and summaries of what the searches returned. A judge model that reads all of it makes more errors in both directions, with more false positives and more false negatives. The remedy is to have the final answer wrapped in `<result>` tags and to grade that part alone. In the Claude Cookbook's Python harness the function that isolates it is `extract_result_tag()`, applied to the joined text of the last response:

```python
from utils.agentic_search import extract_result_tag

answer = extract_result_tag(final_text)
```